**Q: I just installed Anthropic's investment-banking plugin. Do I have to type a slash command to get deal tracking, or will normal phrasing work?**

Normal phrasing is covered. The deal-tracker skill in the investment-banking plugin (repository anthropics/financial-services) lists six trigger phrases: "deal tracker", "deal status", "where are we on", "process update", "deal pipeline" and "weekly deal review". The plugin also lists a `/deal-tracker` command, described as "Track live deals, milestones, and action items", for anyone who prefers a command. The skill names three situations it is meant for: managing a book of business, tracking process milestones, and preparing for weekly deal reviews.